**Who enforces the limit, and in what unit?**

Two questions separate the two budget features on Claude Platform. If the platform itself stops the work and the unit is US dollars expressed in cents for one session, you are dealing with a Managed Agents session budget (beta). If the model paces itself against an advisory token count inside a single agentic loop, you have a Messages API task budget. Developers on the Messages API use the second kind, because the first is unavailable there.